**Q: Claude Code printed "Could not verify your worktree" when I resumed. I assume the link to the worktree is gone for good and I should recreate it?**

No. `Could not verify your worktree <path> this time` usually has a transient cause, and Claude Code keeps the binding between the session and its git worktree. For now the interactive session continues in the current directory without isolation, so resume again to retry.

If the message keeps returning, enter the worktree in a new session and read the refusal message, then follow the recovery for that refusal. It can name the main checkout's git metadata rather than the worktree's. In that case, repair the main checkout, for example a permissions problem on its `.git`, and don't delete the worktree.